**We prototyped a form-filling browser agent on the Claude API using Claude Opus 5.6, with Claude Fable 5.2 as a backup. Now it has to ship on Microsoft Foundry hosted on Azure. Do both carry over?**

Neither does. For the browser use tool, Microsoft Foundry (hosted on Azure) lists no Claude Fable model and no Claude Mythos model, and Claude Opus 5.6 is absent too. The Opus versions it supports through the Messages API are Claude Opus 5.5, Claude Opus 5, and Claude Opus 4.8, alongside Claude Sonnet 5.6, Claude Sonnet 5.5, Claude Sonnet 5, and Claude Haiku 5.5.

Hosting matters here. Microsoft Foundry (hosted on Anthropic) has the same list as the Claude API, which includes Claude Opus 5.6 and the Fable and Mythos models.